**A report for month-end only**

A controller at a media group wants only monthly figures for the close. The script she inherited downloads every spending cap in the company's Claude Enterprise organization and then deletes the daily and weekly lines in a spreadsheet.

The filtering can happen in the request. List Effective Spend Limits (`GET /v1/organizations/spend_limits/effective`, Claude API) accepts a `period[]` query parameter that restricts the report to chosen limit periods. It takes up to 3 values from `"daily"`, `"weekly"` and `"monthly"`.

```bash
curl -G https://api.anthropic.com/v1/organizations/spend_limits/effective \
    --data-urlencode "period[]=monthly" \
    -H 'anthropic-version: 2026-10-21' \
    -H "Authorization: Bearer $ANTHROPIC_API_KEY"
```

Leaving `period[]` out explains what she saw before: one row for each period that a member resolves a spend limit for. Claude Console organizations cannot use this endpoint; it is for Claude Enterprise organizations only.